**Q: The tasks in the Claude Cookbook tool evaluation sample took 20 to 40 seconds. I assumed the calculator tool was just slow to run. Is that it?**

The report's timings say otherwise. In the "Tool evaluation" notebook's sample report (September 10, 2025), each task lists a `durations` array with one timing per tool call, and every calculator call recorded roughly 0.0001, for example `8.916854858398438e-05` or `0.000156402587890625`. The tasks as a whole took far longer: 20.41s for the sphere surface area, 28.69s for the standard deviation and 38.37s for the pH calculation. Even the pH task's 16 calls add up to a tiny total. Executing the tool was a negligible part of task duration, so nearly all of the time was spent outside the calculator's own execution.